For months, the analysts at a market research agency have used Claude Desktop with a configuration that IT placed on their laptops. Their administrator, Wanjiru, is now moving to browser-managed settings hosted by Anthropic, and the analysts keep asking whether their earlier work will come along.

Wanjiru is adopting the Enterprise Admin Console, which centrally manages Claude Desktop 3P, the setup that sends model requests to the organization's own inference provider. Because her devices already have a Claude Desktop configuration, she should prepare to migrate them before anyone signs in to the new organization. Timing is the point, so she holds back the sign-in instructions until that preparation is done. As for the analysts' question, Claude Desktop can bring users' earlier work along. Whether it does so by default depends on the inference provider, so Wanjiru checks the behavior for her provider before promising anything.